Whether a comparative claim may run depends on company policy, and Anthropic's product-legal plugin records that policy as one of three positions: allowed with substantiation, discouraged, or never. It also notes who reviews copy (product counsel or separate marketing legal), what backing a claim needs before shipping, and which claim patterns the company's seed review documents show being commonly rejected. The cold-start-interview skill stores these four answers in the practice profile under Marketing claims.